`mcp_servers` (Java, PHP: `mcpServers`; C#: `McpServers`; Go: `MCPServers`) is one of two places to edit when Claude Sonnet 5.6 rejects an MCP connector server name with a 400 error. The other is `tools` (C#, Go: `Tools`), so the rename goes into both. To find out whether a given name is acceptable in the first place, send Claude Sonnet 5.6 a request listing that server and see whether it is refused.